**A conversation during an on-call shift**

Two engineers are looking at a Claude Managed Agents session that is working on the wrong branch. Their agents run on Claude Models on Google Cloud (Anthropic managed), where Anthropic operates the Claude API and Google Cloud handles access and billing.

**Noor:** Quickest fix is to pull the Google Cloud permissions from the identity that launched it.

**Dmitri:** The session would carry on. Access gets checked when a session or deployment is created, and there's no repeat check while it runs.

**Noor:** Then how do I halt it?

**Dmitri:** Send it a `user.interrupt` event. After that, hold off on any `user.message` event, even a short one telling it to stop.

**Noor:** Sent. Do I delete it now?

**Dmitri:** Wait until the status shows `idle`. Then archive or delete it, but only if we have no more use for it.

**Noor:** For the follow-up, what else does Managed Agents give us here besides sessions?

**Dmitri:** Permission policies, session budgets, outcomes, vaults, agent configurations, GitHub access, event deltas and async tools, among others. Note in the ticket that each of those is labeled beta.

**Noor:** Someone proposed splitting this job across agents and moving it to our own machines.

**Dmitri:** Multiagent orchestration is offered in beta, along with dynamic workflows and session threads. Cloud sandboxes, self-hosted sandboxes and memory stores are beta too. Before we pick self-hosted, we have to go through what "Features not supported" says about memory stores and workers.

**Noor:** Status just changed to `idle`. Archiving it.